**Intent taxonomies in Claude-based support ticket classification**

A *user intent category* names the reason a customer opened a support ticket. The complete list of such categories, often called a taxonomy, is what Claude chooses from when it classifies tickets through the Claude API. The quality of this list is crucial to accuracy: the better defined the categories, the more effectively Claude routes, in direct proportion.

One example taxonomy has twelve top-level categories: technical issue, account management, product information, user guidance, feedback, order-related, service request, security concerns, compliance and legal, emergency support, training and education, and integration and API.

Each category can be divided into subcategories. Three of them illustrate the pattern:

| Category | Example subcategories |
|---|---|
| Technical issue | Hardware problem, software bug, compatibility issue, performance problem |
| Account management | Password reset, account access issues, billing inquiries, subscription changes |
| Emergency support | Critical system failures, urgent security issues, time-sensitive problems |

A customer who writes "I want to move to the annual plan" would belong under account management, in subscription changes. One who reports that a page takes far too long to load would belong under technical issue, as a performance problem.

Taxonomies may not stay fixed, because products and customer needs evolve. With a traditional machine learning approach, changing an established system is laborious and data-intensive. Claude can adapt to revised class definitions or brand-new classes without extensive relabeling of training data, so the likelihood that categories will change is itself a reason to prefer an LLM such as Claude for the classification task.